**Q: Which Zoom scopes handle the contact lists attached to outbound campaigns?**

Campaign contact lists in Zoom Contact Center have their own pair of classic OAuth scopes. The reference in the Zoom plugin for Claude associates `contact_center_outbound_campaign_contactlist:read:admin` with Get a campaign contact list and List campaign contact lists.

The write scope, `contact_center_outbound_campaign_contactlist:write:admin`, carries the short description "Create campaign contact list", but its APIs go further than creation. It covers Create a campaign contact list, Update a campaign contact list and Remove a campaign contact list. In both scope names, `contactlist` is spelled as one word.